**Q: Am I reading this correctly that the Plan reviewer in the road trip planner quickstart has its tools switched off? And if so, how does it answer the planner?**

You are. Its toolset in `agents/plan-reviewer.md` is deny-by-default:

```yaml
tools:
  - type: agent_toolset_20260401
    default_config:
      enabled: false
```

The quickstart's README gives two reasons. It is a security boundary, because a poisoned draft has no tool to reach. It also keeps the review fast, because the reviewer, which runs `claude-opus-5`, judges the draft text alone.

The critique still routes back to the planner. Agent-to-agent messaging in Claude Managed Agents is platform machinery, not a tool, so disabling the toolset does not cut it off.